Stolen credentials can still be usable from an address that you trust if other parties send traffic through it too. That is the concern with shared proxies: someone with a leaked key or a stolen sign-in could potentially route through one and get in. Claude Platform and Claude Enterprise organizations should keep this in mind when filling in their IP allowlist (beta), since proxies are on the checklist of networks to list before the feature is turned on.